Camille is passing a departing editor's laptop to a new hire. She exported the editor's Claude chats and skills to a folder on the desktop and plans to hand the machine over as it is.

For Claude for M365, on both Windows and macOS, exported copies belong off the device and outside the user's profile, and they must be treated as a secret. Camille first confirms that her off-device copy holds every folder she copied. She then deletes the output folder from the laptop, along with any folders that were moved out of the Office folder when a Windows store restore was undone.

That still leaves the add-in's own storage, which can hold credentials. It stays on the laptop until she removes the editor's operating system profile or wipes the device.